`review-responses/` is where your team's response files go in a Google Cloud bucket used for Enterprise Frontier Safeguards (beta) customer-owned storage. It sits inside the folder named after your Anthropic organization ID. Those response files are the single exception to the rule for that folder: apart from them, don't add objects there, and don't change, move or delete the objects it holds.